**`tool_result` content types for programmatic tool calls (Claude API)**

The `content` field of a `tool_result` block holds a tool's output. When that block answers a programmatic tool call, meaning a call made by Claude's code in the code execution tool (version `code_execution_20260120` or later), the field accepts two forms: a string or `text` blocks. Image blocks, document blocks and all other content block types are rejected. This block uses the string form:

```json
{
  "type": "tool_result",
  "tool_use_id": "toolu_01",
  "content": "[{\"customer_id\": \"C1\", \"revenue\": 45000}]"
}
```